**Why the grace period must span a Claude Code runner's whole drain**

The grace period for a Claude Code self-hosted runner has to last through the complete drain, including the final `post-session` hook, because some stop mechanisms ignore process-group boundaries. When `terminationGracePeriodSeconds` runs out, Kubernetes sends `SIGKILL` to the entire container. Systemd's default, `KillMode=control-group`, has the same reach. Mechanisms of this kind are cgroup-wide kills, and they take down the hook along with everything else even though it has a separate process group. Runners are part of self-hosted environments, in public beta for Team and Enterprise plans.